**`stream.startVideo` with HD options in the Zoom Video SDK**

`stream.startVideo` is the Zoom Video SDK call that the HD Video Resolution guide, in the partner-built Zoom plugin of Anthropic's knowledge-work-plugins repository, uses to start video with HD enabled. Setting `hd: true` enables 720p, and setting `fullHd: true` enables 1080p if it is supported. The example also passes `captureWidth: 1280` and `captureHeight: 720`, and it awaits the call.

```javascript
// Start video with HD enabled
await stream.startVideo({
  hd: true,           // Enable 720p
  fullHd: true,       // Enable 1080p (if supported)
  captureWidth: 1280,
  captureHeight: 720
});
```